Anthropic's AI for Science Program carefully reviews every application submitted for its free API credits. Individual replies, however, are not sent for submissions that are not approved. The reason is the substantial number of applications Anthropic receives. An applicant whose entry is unsuccessful should therefore not expect a personal message explaining the outcome, even though the entry was part of the review.